**The `document_id` path parameter**

`document_id` is the only path parameter of Delete project document, the Claude Compliance API endpoint that permanently hard-deletes a project document. It is a string holding the document's tagged ID, such as `claude_proj_doc_abc123`. The value goes at the end of the URL path, in place of the placeholder:

```
DELETE /v1/compliance/apps/projects/documents/{document_id}
```

Whichever document that ID names is the one removed, and the removal is permanent.